"Offering too many options" is an anti-pattern in Agent Skill authoring. A Skill's instructions should not present multiple approaches unless necessary, because a list such as "You can use pypdf, or pdfplumber, or PyMuPDF, or pdf2image, or..." is confusing. The better form gives Claude one default plus an escape hatch, meaning an alternative for a specific case:

````markdown
Use pdfplumber for text extraction:
```python
import pdfplumber
```

For scanned PDFs requiring OCR, use pdf2image with pytesseract instead.
````